**Reference card: three suspicious score patterns in a Claude API eval**

Keep this card near when hillclimbing, that is, improving a prompt or configuration of a Claude API application over repeated scored rounds. Each row pairs an odd pattern with a cause to rule out.

| Pattern | Suspect | Test |
|---|---|---|
| A sudden, large jump in the headline | An aggregation mixup | Recalculate from per-case `grade` values |
| Healthy gain on train, flat held-out set | A train slice chosen by low score | Look at how the split was drawn |
| Score is nearly the same with the lever on or off | An unwired mechanism | Disable run, enable run, transcripts |

**The jump.** An aggregate field in a results file is not evidence on its own. It may hold a sum where a mean was intended, or count per rep where per case was intended. Either slip produces a phantom breakthrough, so the figure that gets reported is rebuilt from the raw rows.

**The one-sided gain.** Cases selected for scoring worst at baseline tend to score higher on a second run through chance alone. This is regression to the mean. If such cases make up the train set, train appears to improve while the held-out set shows nothing. The prevention is a random split, stratified by `tags[0]`, in which baseline scores never choose the cases.

**The indifferent score.** The mechanism is whatever the score should depend on, such as a tool, a memory store or an instruction file. Two runs verify it. Switched off, it should pull the score down. Switched on, it should be visible at work in the transcripts. Little movement in either direction means that tuning this lever will not register in the eval.